The advisor tool turned away three models as advisors when used with Claude Sonnet 5.5, according to the launch notes of September 28, 2026. The rejected advisors were Claude Opus 4.8, Claude Opus 4.7, and Claude Sonnet 5. Anthropic counted this among the five ways that code written for Claude Sonnet 5 could break on Claude Sonnet 5.5, so an advisor configuration naming any of the three needed attention during migration.